**Sent five Claude Tag API requests, and only some show up in the Activity Feed. Which ones get skipped?**

Assuming the Compliance API is on for your organization, three kinds of request record nothing:

* `GET` requests, which only read.
* Requests that were refused before anything was stored.
* Requests that change nothing.

The third kind has an exception: when a request changes nothing but sends a secret, it isn't covered by that skip. Compare your five calls against the list, and the missing ones should be reads, early refusals, or no-op updates without a secret. The Claude Tag API is a beta feature for Claude Enterprise organizations.